At a community orchestra, the librarian's Google account can see material that the organization's automation account cannot. The developer considered asking the librarian to share a personal login with Claude.

The Claude Tag API (beta, Claude Enterprise organizations only) offers another route. A `gcp_service_account_key` credential in a Bundle has an optional `subject` field: the email address of a Google Workspace user to act as. With it, Claude acts as that user; without it, Claude acts as the service account. The field sits in `auth` beside `type`, `key` and `scope`:

```json
{"subject": "librarian@example.com"}
```

One prerequisite lies on Google's side. The service account needs domain-wide delegation before `subject` can be used, and a Google Workspace administrator is the one who grants it.